**Where subject, standard and anchor task are stored**

A math lesson's anchor task needs one version for the teacher and another, in second person, for the student to read:

```
{teacher: <launch script + facilitation note>, student: <the task as
the student reads it, second person>}
```

That shape is stored as `shared.anchor_task`. The verbatim CCSS-M standard goes in `shared.standard_code` / `shared.standard_text`, two or three verbatim SMP names go in `shared.smps`, and the value `"Mathematics"` goes in `shared.subject`. These assignments come from the `lesson.json` math mapping of the `k12-lesson-plan-creation` skill in Anthropic's k12-teacher-skills repository.